**Clearing old reasoning as well as old tool output**

A developer of a financial-analysis agent already drops stale tool results on the Claude API, but the model's extended-thinking blocks still take up context. He wants those trimmed too.

The `clear_thinking_20251015` context edit clears extended-thinking blocks. It uses the same config shape as the tool-result edit, `clear_tool_uses_20250919`, with a different `type`. Order matters when both are used: `clear_thinking_20251015` must be the first entry in the `edits` array. This Python sketch shows the ordering, with the thinking edit's other settings omitted:

```python
betas=["context-management-2025-06-27"],
context_management={
    "edits": [
        {"type": "clear_thinking_20251015"},
        {
            "type": "clear_tool_uses_20250919",
            "trigger": {"type": "input_tokens", "value": 30_000},
            "keep": {"type": "tool_uses", "value": 4},
        },
    ]
},
```

Since his existing configuration lists only the tool-clearing edit, he inserts the thinking edit ahead of it.